**Worked example: a markdown question that crosses two capabilities**

An operator using a merchant agent, the business-facing kind of commerce agent, asks: "if I mark this down 15%, do I have enough stock to cover the demand?" Anthropic's commerce agents guide (September 2, 2026) uses this request to show where evals written per capability fall short.

**What is being asked.** It is a pricing question and an inventory question together.

**The right answer.** The agent stages the markdown, meaning it proposes the change for approval, and attaches a stock projection. The wrong answers do one part and skip the other.

**Why ordinary cases miss it.** A per-capability eval grades only its own half. The guide's advice is to write cases for requests that need two neighboring capabilities together and to grade both halves of the answer.

**Who owns the pieces.** Under the guide's rule that ownership follows the systems, every skill and tool has a single owner team. In its example, pricing owns the promotion tools and the pricing skill, and care owns the order and returns tools and the customer-care skill. The shared prompt's common parts have a single platform-level owner, and its domain-specific section has a domain owner.

**Why the teams still share one agent.** An agent lacks the strict module boundary of a service, so a pricing change sits in the same context window as checkout. Giving each business unit its own subagent is the tempting response, but the guide rejects it for quality reasons and manages the risk through process.

**One more case to write.** Every positive case needs a negative counterpart, such as a "should just do it" for each "should ask" and a "should serve" for each "should refuse." The guide's authors find missing negatives to be the most common gap in a suite.